**Decision guide: choosing a path for a PDF request in the view-pdf skill**

The view-pdf skill, from the pdf-viewer plugin in Anthropic's anthropics/knowledge-work-plugins repository, gives Claude a live PDF viewer. These questions follow the choices that the skill sets out.

**Does the user only want the content?** For "Summarize this PDF", "What does page 5 say?" or "Extract the table from section 3", the skill sends Claude to the native Read tool. The viewer is reserved for interactive requests, such as highlighting key terms for review, filling a form or signing a page, because its worth lies in displaying the document and sharing the markup work.

**Does Claude need text in order to mark up the document?** The `get_text` action of the `interact` tool extracts text from page ranges, up to 20 pages. Its purpose is reading content to decide what to annotate, and the skill rules it out for summarization. A companion action, `get_screenshot`, captures a page as an image so that annotations can be checked.

**Is the form simple and well labeled?** Calling `display_pdf` with `elicit_form_inputs: true` prompts the user for values upfront.

**Are the field names cryptic or missing?** The visual workflow applies when labels are printed on the page rather than stored in field metadata. Claude is told to inspect the `formFields` that `display_pdf` returns, take screenshots, and match bounding boxes to printed labels for names such as `Text1` or `Field_7`. It then asks for values by visual label or infers them from context, and runs `fill_form` and `get_screenshot`. The user confirms or edits in the viewer, with live visual feedback that headless form tools do not give.